`KEEP_TURNS < turn` is the guard in Anthropic's Python keep-tail compaction example (Claude API, beta `compact-2026-09-04`) that stops compaction from running on an empty slice. It appears in the trigger condition:

```python
if conversation_tokens > COMPACT_AT_TOKENS and KEEP_TURNS < turn < len(QUESTIONS):
```

Here `turn` is the current turn number counted from 1, `KEEP_TURNS` is how many turns stay verbatim, and `QUESTIONS` lists the user messages. Because more turns must exist than are kept, the older part sent for summarizing always has content.